**Questions and answers: stored domain and ID on Claude Enterprise MCP tunnels**

*Will setup catch a mistyped tunnel domain?*
No. The setup component can't check the domain. It stores the domain and the tunnel ID during its first run.

*What does the correction involve?*
It has a fixed sequence. First the wrong value is edited without being deployed, next come credentials for the correct tunnel when the install needs them, and last the correct value is deployed.

*Our tunnel's page in claude.ai has no **Connect tokens** section. Does that matter?*
Yes. A missing **Connect tokens** section identifies a research preview tunnel, as does a **Beta** badge or a **Beta token**. The correction steps cover these tunnels only on release 3.0.0 or later.

*What are the options on a release before 3.0.0?*
A research preview tunnel on an earlier release has two: follow the upgrade from research preview, or contact the Anthropic account team.

*Only the domain was wrong. Do we need new tokens?*
No. A domain-only error goes from the edit directly to deployment.

*The ID was wrong. Can we still skip the credentials stage?*
Only when every one of these statements is true:

- The install's connect token appears on the correct tunnel's page.
- The fingerprint of its certificate authority (CA) appears there too, and isn't revoked.
- Setup has never passed using a setup token from another tunnel.

*And if one of them is false?*
The credentials stage applies. It covers storing a connect token, where the install's token isn't on the correct tunnel's page, and letting the correct tunnel trust the install's CA.